**Q: I just want to run a quick pilot of Claude Desktop on 3P against our LLM gateway. What's the least-effort way to authenticate?**

Use a static API key. For Claude Desktop on third-party (3P), that option suits a proof of concept, and it also fits when your gateway already issues per-team keys. You generate the key in the gateway itself, and the devices need no preparation. The key reaches devices through the managed profile, as the `inferenceGatewayApiKey` setting. Keep in mind that it's a long-lived secret that you're distributing in that profile. If you later want per-user attribution or your identity provider's enforcement, single sign-on is the credential option for that.